The eval runner for a Claude-powered travel-planning agent reports no errors, yet one round's score sags. Opening the zero-scored cases, the developer sees "retries exhausted" in some transcripts and completely empty outputs in others.

The hill-climbing guide in the `claude-api` skill warns about this trap when categorizing failures in a stalled eval loop. Some harnesses (the code that runs and records eval cases) score an infrastructure failure instead of raising an error. Zero-scored cases whose transcripts carry infra markers, such as exhausted retries, stall ceilings or empty outputs, therefore belong in the harness / infra bucket, the same as cases that visibly errored.

These scored-in zeros need a handling rule, and the order matters: the rule is decided before scores are compared. The developer settles how such cases count, then looks at how the variants stack up. The harness itself still needs fixing.